FutureHouse's Claude-powered platform lets researchers see why specific citations were chosen and the reasoning behind conclusions, which, according to Anthropic's case study, creates the provenance that scientific work demands. Skarlinski of FutureHouse described the agents this way: "Our agents function like next-generation search tools that not only process vast amounts of data but also explain their reasoning."